The 500-line guideline is the token budget for Agent Skills: for optimal performance, the body of `SKILL.md`, the file holding a Skill's main instructions for Claude, should have fewer than 500 lines. Content beyond that belongs in separate files, following progressive disclosure, the pattern in which Claude loads only the files a task requires. References to those files should stay one level deep. A file such as `reference/finance.md` consumes no context tokens until Claude actually reads it.